**Q: New teacher here. Where do the sub-skills and common student mistakes in a `k12-lesson-plan-creation` math lesson come from?**

Both come from Learning Commons Knowledge Graph calls that use the standard's identifier, `caseIdentifierUUID`:

```
find_learning_components_from_standard(caseIdentifierUUID)
find_misconceptions_for_standard(caseIdentifierUUID, subject="Mathematics")
```

From the first call, this skill in anthropics/k12-teacher-skills takes up to 5 sub-skill descriptions. They serve as SWBAT ("students will be able to") bullets and as look-for row labels in the observation template, and the rest are discarded. From the second, it takes the 3 most relevant misconceptions and keeps only the student behavior and the teacher move, which Claude is told to rewrite in its own words. If the misconception call returns no results, the instruction is to draft 3 from training knowledge.